Instant rollout and staged rollout both use the same call in the Claude Enterprise Plugins API, `POST /v1/organizations/plugins/{plugin_id}/versions`. In an instant rollout, members normally get the new version the moment it is stored, though they can lose the plugin when content scanning is enabled. In a staged rollout, the files are saved but nobody is served them until a person or script selects that version. What separates the two outcomes is the plugin's pin: unpinned plugins roll out instantly, and pinned plugins hold the upload back.